Payroll can miss budget for five separate reasons. The number of people may differ, measured as (Actual HC - Budget HC) x Budget Avg Comp, with HC standing for headcount. Average pay may differ, measured as (Actual Avg Comp - Budget Avg Comp) x Budget HC. The level or department mix may shift, hiring may run earlier or later than planned, and unplanned departures may save money that backfill costs partially offset. These headcount, rate, mix, timing and attrition components form the headcount/compensation decomposition in the variance-analysis skill of Anthropic's finance plugin.